`plugin_ids`, the list sent when updating a Claude Tag Bundle's plugins, decides what survives the update. A Bundle loads plugins into Claude's sessions in Slack, and the beta Claude Tag API (Claude Enterprise only) removes every plugin that the request leaves out. That includes a plugin someone added in claude.ai after you read the list, so an old copy of the list is unsafe to send. Build the request from a fresh read. An empty list is the extreme case: it removes all of the Bundle's plugins, and the rules for plugin updates cover how to send one.